**Q: Where's the subagent endpoint in the Claude Messages API? And does a subagent see my main conversation?**

You don't need a special endpoint. With the Messages API, a subagent is just another request with its own `messages` array. It sees only the context you put in that request, so it has no view of the main agent's conversation unless you pass it along. Its answer then goes back to the main agent. For example, to have a subagent check one fact in an insurance claim, send a new request whose messages hold the claim record and the question:

```python
messages = [{"role": "user", "content": f"{claim}\n\nWas a police report filed?"}]
```

In that Python line, `claim` is the record's text. Add the reply to what the main agent reads when it decides.